An agent in Claude Managed Agents can get tools beyond its prebuilt set in two ways. Tools from an MCP server listed in the agent's `mcp_servers` arrive through a toolset entry that points at that server:

```json
{"type":"mcp_toolset","mcp_server_name":"…"}
```

Work that the developer's own client should perform follows another path. After an `agent.custom_tool_use` event the session idles with `requires_action` until the client has run the tool and returned a `user.custom_tool_result` with the matching `custom_tool_use_id`. Tools of this client-executed kind are custom tools, declared as `{"type":"custom", name, description, input_schema}`.